**`image_tag` and immutable tags in the Claude apps gateway AWS example**

`image_tag` is the Terraform variable that names the Claude apps gateway image tag to deploy in the AWS example of anthropics/claude-code. The ECR repository enforces immutable tags, and `gateway.yaml` is baked into the image. Any edit to `gateway.yaml` therefore means rebuilding the image under a new tag and bumping `image_tag`. The example's `setup.sh` script automates this by tagging images in the form `<version>-cfg<sha8-of-gateway.yaml>`.